**Where does the cost of an advisor consultation show up? I don't see it in my primary thread's numbers.**

It isn't meant to be there. In Claude Managed Agents (beta header `managed-agents-2026-04-01`), an advisor is a more capable model listed in the agent's `multiagent` roster, which the working model can consult in the middle of a turn. Each consultation runs as an actual session thread, and the spend is recorded on that advisor thread instead of being merged into the primary thread's figures.

Pricing one takes two steps. First, grab the thread id from the consultation's `session.thread_created` event. Second, retrieve that thread and read its `usage`. Repeat for each consultation, because every one of them gets a fresh thread.